Three separate spreadsheets track a bakery's Claude-powered cake-order assistant: one for accuracy, one for speed and one for cost. Judging a single prompt edit means lining up all three by hand.

The status table of an eval hill-climb (iterating on a Claude app against a fixed eval) merges them into one row per round:

| round | change (one line) | test | train | s/turn | out toks | tool calls | $/run | spend |
|---|---|---|---|---|---|---|---|---|
| 0 | baseline | 0.62 | 0.60 | 19.8 | 480 | 3.1 | $2.60 | 2.60 |

The round number and a one-line description of the change come first. Quality follows as test and train scores, then performance as s/turn, output tokens and tool calls, then cost as `$/run` and spend. Round 0 is the baseline, and the row above holds example values. The table is written at the top of `narrative.md` after every round and kept current.